A quarterly calendar reminder tells the lone developer of a language-flashcard app to generate a new Claude API key and paste it into the build system's secret store. Twice the reminder was missed, and once the paste broke a deploy.

Workload Identity Federation removes the chore, because it leaves no static secret to mint, store in CI, rotate or leak. The build job presents a signed JWT (JSON Web Token) from its own identity provider. Anthropic validates that JWT against trust rules that the developer has configured in the Claude Console. When the check passes, Anthropic returns a short-lived Anthropic access token bound to a service account, which is a named, non-human identity in the organization. The job calls the Claude API with that token.

Short lifetimes limit the harm from a leak, but federation alone is not a complete security solution.